# Design note: plugins, skills and schedules beyond Cowork

Two Claude Desktop versions dated 2026-09-02 extended to Chat and Code several abilities that people knew from Cowork. Most of these changes were made for third-party (3P) deployments.

**Chat.** Version 1.44121.4 added support in Chat for skills that come from organization-provided plugins. Users who have Chat only were also given a view of those plugins under Customize, where they can see and manage them as Cowork users do. This was a 3P change.

**Devices without Cowork.** Version 1.44121.1 addressed 3P devices on which Cowork isn't available. It added the ability to install and update plugins from marketplaces that an administrator has configured, starting from either the Code tab or the Cowork tab.

**Code.** The same version gave the Code tab in 3P deployments local scheduled tasks, matching what Cowork already offered. Both the Scheduled page and the command came with it:

```
/schedule
```

Attaching files in SSH Code sessions was added for 3P deployments alongside it.

**Cowork itself.** Skill handling in Cowork also moved in v1.44121.1, as a Cowork change and not a 3P-specific one. An update started from a file card or a skill proposal began to apply in a single step, with an Undo toast (a brief notice) replacing the confirmation dialog. The safeguard therefore comes after the action: the update lands first and can then be reversed. Some cases still show a confirmation, and in those the pre-selected action is the Update button.